**Q: When Anthropic undoes an automatic raise on a Claude Enterprise member's spend limit, what does the member end up with?**

There are two possible outcomes, described in the organization API by the union type `SpendLimitAutoRaiseRevertsTo`. An automatic raise is set on a per-user limit when the member's increase request is approved automatically, and this type says what the later revert does.

With `SpendLimitAutoRaiseRevertsToAmount`, the revert restores the per-user amount the member had earlier. With `SpendLimitAutoRaiseRevertsToInherited`, the revert removes the per-user limit, so that an inherited limit applies to the member again. In the first case the member keeps a per-user limit at the old value; in the second, the per-user limit is gone.